**`/claude-api managed-agents-onboard` in Claude Code**

`managed-agents-onboard` is a subcommand of Claude Code's bundled `/claude-api` skill with three forms. With no argument, it walks through creating a new Managed Agent; this form predates v2.1.221. With a `<url>`, it builds the Managed Agent that the page at that URL describes. With a `<quickstart-name>`, it builds one of the Console's quickstart templates. Both argument forms require v2.1.290 or later. Given one word that isn't a template name, Claude lists the valid names.

```text
/claude-api managed-agents-onboard deep-researcher
```